An integration contractor has copied a path such as `/virtual_agent/report/surveys` into her script and now needs to know which host goes in front of it. She would also like the machine-readable definition of the API to check her work against. The Zoom plugin's Virtual Agent reference, in the anthropics/knowledge-work-plugins repository, gives both. Requests to the Zoom Virtual Agent API use the base URL `https://api.zoom.us/v2`, so her full address becomes:

```
https://api.zoom.us/v2/virtual_agent/report/surveys
```

The canonical OpenAPI JSON, the official description of the API's methods and paths, is published at https://developers.zoom.us/api-hub/virtual-agent/methods/endpoints.json. The plugin's own list of endpoints mirrors that document. For authentication details the reference points to a separate file, `authentication.md`.